The agreement has been signed, and Priya, an associate at a mid-sized firm, wants the engagement out of her working list without losing its files. The privacy-legal plugin in Anthropic's claude-for-legal repository handles this with its close subcommand:

```
/privacy-legal:matter-workspace close acme-msa-2026
```

Running `close <slug>` confirms that `matters/<slug>/` exists, then appends a "Closed" entry with today's date to the matter's `history.md`, its dated event log. The whole folder is moved from `matters/<slug>/` to `matters/_archived/<slug>/`, where it stays readable. One further step depends on what Priya was working on. If the matter she closed was the active one, the skill sets the `Active matter:` line in the practice-level CLAUDE.md to `none — practice-level context only`, so no closed matter is left marked as active.